# `TeammateIdleHookInput` in the TypeScript Agent SDK

`TeammateIdleHookInput` is the input type for the `TeammateIdle` hook event in the TypeScript Agent SDK. Besides `BaseHookInput` and the literal `hook_event_name: "TeammateIdle"`, it has two required strings, `teammate_name` and `team_name`. The second one is deprecated since v2.1.178. It holds the session-derived team name and will be removed, even though the type still declares it as required.

```typescript
type TeammateIdleHookInput = BaseHookInput & {
  hook_event_name: "TeammateIdle";
  teammate_name: string;
  /** @deprecated since v2.1.178. Carries the session-derived team name; will be removed. */
  team_name: string;
};
```